**Archive Session Thread with curl (Amazon Bedrock, beta)**

Archive Session Thread, part of the beta Claude Managed Agents API on Amazon Bedrock, can be called from curl. The request goes to the regional host `bedrock.$AWS_REGION.amazonaws.com` and is signed with AWS SigV4. The access key ID and secret access key are passed through `--user`, and the session token goes in `x-amz-security-token`.

```bash
curl https://bedrock.$AWS_REGION.amazonaws.com/anthropic/v1/sessions/$SESSION_ID/threads/$THREAD_ID/archive \
    -X POST \
    -H 'anthropic-version: 2026-10-21' \
    -H 'anthropic-beta: managed-agents-2026-04-01' \
    --aws-sigv4 "aws:amz:$AWS_REGION:bedrock" \
    --user "$AWS_ACCESS_KEY_ID:$AWS_SECRET_ACCESS_KEY" \
    -H "x-amz-security-token: $AWS_SESSION_TOKEN"
```